**Q: I assumed the Dx Xaf plugin for Claude is nothing but a bundle of skills with no outside connection. Is that right?**

Not quite. Dx Xaf, the Claude marketplace plugin for DevExpress XAF (eXpressApp Framework), also includes a component named Dxdocs, and its listing says that Dxdocs connects to api.devexpress.com. In the "What's included" list, Dxdocs comes first and stands apart from the skills, which follow under names such as devexpress-xaf-appearance, devexpress-xaf-business-logic, and devexpress-xaf-controllers. The plugin therefore contains two kinds of things: XAF skills for EF Core and XPO, and Dxdocs with its connection to api.devexpress.com.